**The tool already ran, so why resend its definition? I'd like to drop the schemas from my second Bedrock call to Claude.**

Leave them in. When you send tool results back to Claude on Amazon Bedrock, including the original tool schemas (the descriptions of your tools) is crucial. The conversation history you're sending still refers to the tool, in Claude's `toolUse` request and in your result. Without the schemas, Claude would be confused about those references and wouldn't understand what a tool such as `get_current_datetime` actually does.

So the second call passes the schemas again, as in this Python line using the `chat` helper from the Claude Academy Amazon Bedrock course:

```python
text, parts = chat(messages, tools=[get_current_datetime_schema])
```